**Getting a planned program off the ground**

After Claude has built an Excel program design toolkit, the first year still has to be scheduled. It moves from planning and partnership development to hiring and training staff, then recruiting participants, launching the program and running ongoing operations. Continuing the same conversation, you can have Claude lay these phases out on a new sheet, marking decision points, dependencies and key milestones. The result is a Gantt-style implementation timeline.